The `TimeoutError` check in the mcp-builder skill's example server for MCP (Model Context Protocol) TypeScript SDK v2 separates a fetch timeout from other fetch failures. If the caught error is a `DOMException` named "TimeoutError", the code throws a readable replacement that reports the 30-second wait and suggests trying again or narrowing the query. Every other error is rethrown unchanged. The skill lives in Anthropic's anthropics/skills repository.

```typescript
} catch (error) {
  if (error instanceof DOMException && error.name === "TimeoutError") {
    throw new Error("The Example API did not respond within 30 seconds. Try again, or narrow the query.");
  }
  throw error;
}
```